`~~chemical database` marks the Chemical database connector category in the Bio-Research plugin, kept in Anthropic's anthropics/knowledge-work-plugins GitHub repository. As a placeholder it stands for whichever chemical database tool the user has connected. ChEMBL is the MCP server included for it, and two other options are listed: PubChem and DrugBank.